**Q: I think my Claude Code settings file has an error. Will `claude doctor` repair it, or is that the same thing as `/doctor`?**

They differ. `claude doctor` runs from the terminal without starting a session, and it is read-only: it prints installation and settings diagnostics but changes nothing. The report includes install health, settings-file validation errors, and Remote Control eligibility, so it is the place to look for the settings problem.

```bash
claude doctor
```

`/doctor` is the setup checkup that you run inside a Claude Code session, and it can also apply fixes. Start `claude` and enter `/doctor` when you want a checkup that can make changes. Use `claude doctor` when a diagnostic printout in the shell is enough.